**Claude Academy: "Evals in production: CI, batch, and drift"**

This Claude Academy lesson sets out four steps that keep an eval (a suite of test cases with expected answers) working after a Claude application launches:

1. Run a few cases on every pull request.
2. Keep a pull request from merging until it passes.
3. Run the full suite as one batch.
4. Grade a sample of live traffic every night.

The first two steps act on prompt edits before they ship, and the last one watches real requests after release.